**My notifier reads `created_by.email_address` to ping each plugin's author, and it keeps crashing. What cases am I missing?**

Several. In the Claude Enterprise Plugins API, `created_by` doesn't always describe a person. Someone working in claude.ai appears like this, and `email_address` might be `null`:

```json
{"type": "user_actor", "user_id": "user_...", "email_address": "..."}
```

An API key appears with a different shape:

```json
{"type": "api_actor", "api_key_id": "apikey_..."}
```

The whole field is `null` when no creator is recorded, as with plugins synchronized from Git. Other actor types might also appear. Test for `null` first, branch on `type`, treat the email as optional, and add a fallback branch for types you don't recognize.